**Flat accuracy after an upgrade may point at the instructions**

Accuracy hardly changed when one measured Claude migration upgraded the model and kept a heavily dated, extended prompt. Results of this kind can mislead, because a newer model takes leftover instructions more literally. Candidates may end up ranked incorrectly, and the bill may rise rather than fall. The leftover instructions responsible are known as legacy scaffolding, and their presence makes a model swap an unreliable test.